To find how many Priority Tier tokens remain before the Claude API rate limits them, read `anthropic-priority-input-tokens-remaining` for input and `anthropic-priority-output-tokens-remaining` for output; both round to the nearest thousand. The per-period maximums are in `anthropic-priority-input-tokens-limit` and `anthropic-priority-output-tokens-limit`. The RFC 3339 times of full replenishment are in `anthropic-priority-input-tokens-reset` and `anthropic-priority-output-tokens-reset`. None of these six response headers applies outside Priority Tier.